**How Terraform handles different changes to `anthropic_beta_telemetry_destination`**

The `anthropic_beta_telemetry_destination` resource in the Anthropic Terraform provider (public beta) manages an OpenTelemetry destination for an organization's workspace spans. Three of its arguments respond to change in different ways.

| Argument | What Terraform sees or does | What to do |
|---|---|---|
| `headers_wo` (request headers) | It cannot see when the value changes. | Also change `headers_wo_version`. |
| `workspaces` (covered workspaces) | An edit made outside Terraform shows in the plan, and the apply undoes it. | Ignore changes if the list is managed elsewhere. |
| `betas` (`anthropic-beta` header values) | Changing only this list updates the resource in place. | Correct the list if the API stops accepting a value. |

The header map is a write-only argument. Such arguments need Terraform 1.11 or later, are never stored in state and never appear in plan output. A new value is sent only when the argument's `_wo_version` companion changes too.

The workspace list is visible to Terraform, so a workspace added or removed outside Terraform gets reverted at apply, which can start or stop that workspace's export. For a list managed outside Terraform, the resource should contain:

```terraform
lifecycle { ignore_changes = [workspaces] }
```

On Claude Platform on AWS that visibility depends on the `ListAccountTelemetryDestinationWorkspaces` action. Without it, Terraform warns and does not see changes to the list.

The values in `betas` are sent in the `anthropic-beta` header in addition to the provider's own `betas`. When the API stops accepting one of them, the fix is to correct the list and run `terraform apply -refresh=false`.